**Anthropic's fingerprint table shows an ML-DSA-65 key, yet I can't find it in `log_keys`, and my saved Access Transparency checkpoints have a single signature. Is something broken?**

Before February 5, 2027, both observations are expected. In the Access Transparency transparency log (beta), a checkpoint is the signed statement covering all log entries. Checkpoints that the log serves from February 5, 2027, have two signatures: one from the ECDSA key and one from the ML-DSA-65 key. Earlier checkpoints have only the ECDSA signature, which explains the ones you saved.

The `log_keys` array returned by `GET /v1/compliance/transparency_log/keys` includes the ML-DSA-65 key only once that key starts signing. It is being added beside the current key, which differs from a planned rotation, where the new key appears in `log_keys` before it signs anything.